A developer building an invoice-reconciliation agent runs a cheap model for the routine work and gives it a stronger model to ask for help, but the logs show the cheap model rarely asks. This setup is the advisor tool on the Claude Messages API (beta, header `advisor-tool-2026-03-01`): a fast executor model consults a higher-intelligence advisor model during generation.

For an executor that under-calls, the fix is a mid-conversation nudge, a short reminder. If a Haiku executor has not called the advisor in its first assistant turn, send the reminder as another user message before the second assistant turn. In Python, once the first turn's tool results are in `messages`:

```python
if not advisor_called:  # flag tracking whether the advisor was called yet
    messages.append({"role": "user", "content": NUDGE_TEXT})  # your reminder string
```

Anthropic's testing found this raised task pass rates by roughly 7 percentage points on Claude Haiku 4.5.